**I remember vision being something only certain models had, and you had to opt in. Still the case with Claude?**

No on both counts. Every Claude model accepts images as input, from `claude-haiku-4-5-20251001` to `claude-opus-5-6`. Vision is always on in the Messages API and always on in Claude Managed Agents, so there is nothing to enable. With the Messages API, you include an `image` content block in your message.

What does vary is the platform that serves the model. Amazon Bedrock, Amazon Bedrock (bedrock-runtime), and Claude Models on Google Cloud (Google managed) take base64-encoded images only, which rules out URL sources and Files API `file_id` sources there. Managed Agents vision is also listed on fewer platforms than Messages API vision, so check your platform rather than your model.